**How to change settings for one call with `WithOptions` in the Anthropic C# SDK**

Most applications share one `AnthropicClient`, yet a particular Claude API call may need different treatment. `WithOptions` applies a modified configuration temporarily, reuses the same connection and thread pools, and leaves the original client untouched.

**Step 1: put application-wide values on the client.**

```csharp
using System;
using Anthropic;
using Anthropic.Models.Messages;

AnthropicClient client = new()
{
    MaxRetries = 3,
    Timeout = TimeSpan.FromSeconds(42),
};
```

`MaxRetries` is the number of retries, and `Timeout` is a `TimeSpan`. `ResponseValidation = true` may go in the same initializer if every response should be checked for correct types on arrival.

**Step 2: override what one request needs.** The lambda receives the options and returns a changed copy built by a C# `with` expression.

```csharp
MessageCreateParams parameters = new()
{
    MaxTokens = 1024,
    Messages = [new UserMessageParam { Content = "Summarize today's build log." }],
    Model = Model.ClaudeOpus5_6,
};

var message = await client
    .WithOptions(options =>
        options with
        {
            MaxRetries = 5,
            Timeout = TimeSpan.FromSeconds(90),
            ResponseValidation = true,
        }
    )
    .Messages.Create(parameters);
```

Only this request runs with five retries, a 90-second timeout and upfront validation. Later calls on `client` still use three retries and 42 seconds.

**Step 3: validate an existing response if that is simpler.** Calling `message.Validate();` on a returned message checks that it is completely well-typed, with no option involved.

**Step 4: treat streams separately.** Once a stream is underway, five minutes without data makes it fail by default. `StreamIdleTimeout` adjusts that allowance, either on the client or through `WithOptions`, and assigning `Timeout.InfiniteTimeSpan` means no limit.